**Covering a site with and without `www.`**

To match both `www.example.com` and `example.com` for `web_search` or `web_fetch` in Claude Managed Agents, used with the `managed-agents-2026-04-01` beta header, write the bare `example.com`. A listed host brings its subdomains with it, and `www.` is one more subdomain, like `docs.` or `api.`. Listing only `docs.example.com` reaches neither its parent nor its sibling `api.example.com`. Uppercase and lowercase letters make no difference to the comparison. This matching rule holds for `allowed_domains` and `blocked_domains` alike, as in this Python config entry:

```python
{"name": "web_fetch", "allowed_domains": ["example.com"]}
```